**API version `2026-10-21` in the `ant` CLI on Amazon Bedrock**

`2026-10-21` is the API version that the `ant` CLI sends by default. On Amazon Bedrock, Claude models numbered 4.6 or lower, such as Claude Opus 4.6, Claude Sonnet 4.6 and Claude Haiku 4.5, don't support it. To call one of those models with `ant`, pass a request body on stdin (standard input) and set `anthropic_version` in that body to `bedrock-2023-05-31`. The field inside the body reads:

```json
"anthropic_version": "bedrock-2023-05-31"
```